An event-planning app lets each customer connect their own chat workspace so an assistant can post updates for them. The developer needs somewhere to keep each customer's logins, and a way to tell which set belongs to which account in his database. In Claude Managed Agents (beta), a vault is the container that holds credentials for MCP servers. With the PHP SDK he creates one with a readable `displayName` and a `metadata` array, where he records the user ID from his own system:

```php
$vault = $client->beta->vaults->create(
    displayName: 'Alice',
    metadata: ['external_user_id' => 'usr_abc123'],
);
echo $vault->id . "\n"; // "vlt_01ABC..."
```

The returned ID starts with `vlt_`. That ID is the value used afterwards when adding credentials to the vault and when attaching it to a session through `vaultIDs`.